A data engineer at a newsroom is loading Claude's Slack configuration into a warehouse. She has sketched two tables, one for channels and one for workspaces, and wonders how much of the parsing code they can share.

Most of it can be shared. In the Claude Tag API (beta, Claude Enterprise organizations only), a channel object carries its IDs, its settings along with their sources, and the times it was set up and last changed. A workspace object has the same fields. Two values in the JSON differ:

| Object | `type` | Contents of `slack` |
| --- | --- | --- |
| Channel | `slack_channel` | `workspace_id` and `channel_id` |
| Workspace | `slack_workspace` | `workspace_id` only |

The values under `slack` are Slack's own IDs. One parser can branch on `type` and read `channel_id` only for channels, which also lets her use a single table with that column left empty for workspaces.